**Q: I'm new to Office add-ins. Every tweak to our Claude manifest means uploading to Admin Center and waiting a day or more. How do people test changes quickly?**

They sideload. Sideloading means pointing Office directly at a local manifest file instead of deploying it through M365 Admin Center, which skips the 24–72 hour cache wait. Anthropic's claude-for-msft-365-install plugin describes it in its debug command as the way to iterate on a Claude Office add-in manifest, and it includes helper scripts for macOS and Windows.

The scope is narrow: a sideloaded manifest is per-user and per-machine, and it doesn't touch the tenant deployment. It is meant purely for debugging and iterating on your own computer.